The orchestrator in the math-proof plugin's siege skill is the Claude session itself, and it neither does the mathematics nor judges it. Judging belongs to fresh `math-proof-judge` subagents, one per step. Reasoning belongs to fresh `math-proof-worker` or `math-proof-worker-deep` subagents, one per query, a query being a self-contained question written by the judge. The round number fixes which of the two worker types is used.